Control in an application built on the Model Context Protocol (MCP) is split three ways, between the model, the application code and the user. Each of these parties has its own server primitive. What the model governs is called a tool, what the app's code governs is called a resource, and what the user governs is called a prompt. Together these make up the three core primitives of an MCP server.